Renske reviews infrastructure plans for a small logistics firm, often a dozen a day. She worries about a one-line edit with a large effect slipping past her, such as a teammate deleting the spending limit from an agent that runs on a schedule.

Version 0.4.0 of the Anthropic Terraform provider (2026-12-18) added warnings for easy-to-miss changes. A plan now warns when a change:

- turns off the Compliance API
- exports prompts and responses from all workspaces
- may send prompts and responses to a new host
- makes a telemetry destination cover every AWS Region
- clears `enabled` on a Claude Tag channel or workspace
- leaves a scheduled deployment with no budget

The last item covers the edit she feared. These are warnings rather than errors: runs that passed before still pass. Renske therefore has to read the warnings in the plan output, because they won't make the run fail.